After you give a colleague one of your Claude skills on a Team or Enterprise plan, you don't need to resend it when you make changes, because your updated version reaches them at next use. They can turn the skill on and work with it, yet its contents are closed to their edits. Revoking access is up to you whenever you like, and it happens without your action if the colleague leaves the organization. This is the view-only arrangement that governs shared skills.